**Looking for a separate permission to download batch output**

An online thrift marketplace tags its listings overnight with batch processing on Claude Platform on AWS. A developer is writing the IAM policy for the worker that watches each batch and then fetches its output. He expects two permissions, one for batch details and one for results, and goes looking for the second.

A single action covers both. `aws-external-anthropic:GetBatchInference` authorizes the batch metadata route and the batch results route, so granting it lets the worker make both reads.

The pairing also works in reverse. A principal under this statement loses both reads:

```json
{
  "Effect": "Deny",
  "Action": ["aws-external-anthropic:GetBatchInference"],
  "Resource": "*"
}
```

Denying this action therefore can't hide results while leaving metadata readable. Creating and listing batches are separate actions: `aws-external-anthropic:CreateBatchInference` and `aws-external-anthropic:ListBatchInferences`.